**Q: Someone told me that admin changes in Claude for Government are all logged and that our own administrators can read the log. True?**

That is true. Claude for Government records every administrative action in a hash-chained audit log, which Anthropic describes as tamper-evident. Organization administrators can review that log directly in the product. There is also a control on Anthropic's own operations: sensitive operations on Anthropic's side require two-person approval. Anthropic grouped these measures under the heading "Oversight by design" in its July 7, 2026 announcement of Claude Code and Claude Cowork in Claude for Government Desktop.